**Q: Can Claude give me an overall read on how our cloud commitments are doing if we add Archera?**

It can. The Archera connector for Claude, which links Claude to your AWS, Azure and Google Cloud commitment portfolio, lets you check portfolio health per cloud. Archera's listing names five things this check includes: savings rate, coverage, utilization, expiring commitments and prioritized next actions. You ask in plain language, with no dashboard to open. For example, you might ask Claude for the coverage and utilization of your Azure commitments, then ask which next actions are prioritized for AWS.